An on-call engineer at an online grocer needs to know what the restocking agent did between 02:00 and 03:00 UTC. So far he has downloaded the whole session history and trimmed it by hand.

The beta List Events endpoint for Managed Agents sessions on Amazon Bedrock can apply that window itself. It offers four date-time query parameters. `created_at[gt]` and `created_at[lt]` are exclusive bounds, while `created_at[gte]` and `created_at[lte]` are inclusive bounds. To include 02:00 exactly and stop just before 03:00, he combines one of each:

```http
GET /anthropic/v1/sessions/{session_id}/events?created_at[gte]=2025-11-04T02:00:00Z&created_at[lt]=2025-11-04T03:00:00Z
```

The names need care. Although all four say `created_at`, each one is compared against the event's `processed_at` value, so the window selects events by that timestamp.